**No answer and no notice in a channel shared with another company**

Mentioning `@Claude` in a Slack channel that your company shares with an outside company can produce complete silence, with neither a reply nor an explanation. That is the default behavior. The people who can change it are an Owner or a Claude Tag admin, who can switch Claude on for this type of channel. The type is called a Slack Connect channel, and Claude Tag, Claude's Slack app, starts out disabled in it.